While debugging a freight-quote calculator, a Rust developer wants the terminal to label which lines are Claude working through weight brackets and which are the quote itself. Her first idea is to split the output on keywords.

No parsing is needed. With extended thinking turned on, the Claude API Rust SDK (the `anthropic` crate, in beta) returns reasoning and answer as different variants of `ContentBlock` inside `message.content`, where `message` is the response:

```rust
use anthropic::types::messages::ContentBlock;

for block in &message.content {
    match block {
        ContentBlock::Thinking(block) => println!("Thinking: {}", block.thinking),
        ContentBlock::Text(block) => println!("Response: {}", block.text),
        _ => {}
    }
}
```

Thinking blocks expose `thinking`, and text blocks expose `text`. The `_ => {}` arm is always required, however many variants the code handles, because the API can add content block variants.